**Trying to limit one expensive thread**

If one thread in a Claude Managed Agents (beta) multiagent session spends more than the others, there is no way to give it a separate ceiling. Every thread counts against the same limit. Pausing still happens thread by thread, so near the cap you may see an in-flight request finishing on one thread after another has already paused at `budget_reached`. The limit they all share is the session budget.